**Q: Cache marker syntax for the Claude API? And can I drop the `type` field if there's only one option anyway?**

Keep it. The marker for prompt caching is a field added to the last block that you want cached, and it is written like this:

```python
"cache_control": {"type": "ephemeral"}
```

You're right that `ephemeral` is the only cache type, but `type` is still a required field. On a text block holding a returns policy in a variable named `POLICY`, the whole block looks like this in Python:

```python
{
    "type": "text",
    "text": POLICY,
    "cache_control": {"type": "ephemeral"},
}
```

The API then caches the request from its start through this block.